A hospital-supply distributor shares Windows workstations between shifts. A new hire logs in to her own OS account, opens Claude Desktop, and the app gets no update, although a coworker's account on the same PC does.

The workstation's machine-wide device management sets `bootstrapUrl` to the company's own bootstrap server, the HTTPS endpoint that returns each user's configuration. In that setup, on macOS and Windows, Claude Desktop checks for updates only after it has applied a response from that server in that OS user account.

The first launch in each account therefore brings no update until a response is applied, and that takes a sign-in where the server asks for one. The same pause happens after an administrator points `bootstrapUrl` at another host.

Once the new hire signs in and the app applies her configuration, update checks begin. Signing out later doesn't stop them.